`Enable Claude Tag` is the switch at the top of the Claude Tag admin page, labeled `Enable Claude Tag for your organization` on the earlier admin page. On an Enterprise plan it must be on for Claude to work in Slack. Launching Claude Tag turns it on, and an Owner can also turn it on. While it is off, every mention and direct message (DM) gets a reply that Claude Tag has been turned off for the organization.